**My MCP client got a 403 that listed only one scope and none of the ones the user had already granted. Is the server buggy?**

No, that behavior is allowed. In the Model Context Protocol (MCP) authorization specification (2026-07-28), the `scope` parameter of an `insufficient_scope` challenge SHOULD list what the current operation needs, consistent with RFC 6750 Section 3.1. The server is not required to repeat scopes that were granted earlier.

Accumulating scopes across operations is the client's job. The Step-Up Authorization Flow, in which a client requests a new token with more scopes, has you compute the union of the scopes you previously requested and the scopes in the new challenge. Authorizing with that combined set preserves the permissions that were already granted.